At Marcus's company, IT swapped the internal plugin marketplace for a new one carrying the same name. Afterward, the data that one of his Claude Code plugins had accumulated seemed to be gone.

Claude Code relocated it. When an organization replaces a marketplace with another of the same name, the data directories of plugins from the old one are moved to `~/.claude/plugins/data/.set-aside/`.

They stay there for a limited time, until the cleanup sweep finds them older than the `cleanupPeriodDays` setting, which defaults to 30 days. Two details work in Marcus's favor. The clock starts on the day Claude Code moved the directory, however old the data inside is. A shorter `cleanupPeriodDays` value in a project's settings also has no effect on this folder. To keep the directory, he has to move it to another location before the sweep deletes it.